**Q: I keep rewriting my "what you'll learn" bullets for a Claude Cookbooks notebook. Is there a set format I can copy?**

There is. The introduction template in the cookbook-audit style guide of anthropics/claude-cookbooks places learning objectives under a bold heading and gives each bullet the same three-part shape:

```
**By the end of this cookbook, you'll be able to:**
- [Action verb] [specific capability] [context/constraint]
- [Action verb] [specific capability] [context/constraint]
- [Action verb] [specific capability] [context/constraint]
- [Optional 4th point for advanced outcome]

[1-2 sentences: How this pattern extends to other use cases]
```

Each objective starts with an action verb, names a specific capability and adds a context or constraint. A fourth bullet is optional and is meant for an advanced outcome. After the bullets, the template closes with 1-2 sentences on how the pattern extends to other use cases.